**I'm new to the Zoom macOS Meeting SDK and I keep finding the advanced features documented in two places, once near the top of the docs and once buried deeper. So these are two different APIs and I have to pick one?**

No, there is nothing to choose between. According to the macOS Meeting SDK versioning reference in the Zoom plugin for Claude, a partner-built plugin in Anthropic's knowledge-work-plugins repository, the SDK docs contain both top-level and nested advanced-feature paths. The reference lists this among its contradiction and drift notes and says to "treat them as parallel documentation organization, not separate APIs." The duplication you noticed reflects how the documentation is arranged, and it should not be read as a sign that the SDK offers two distinct interfaces for those features.